**Refusing Opus 4.6 from a PowerShell script**

A Windows project can reject requested switches to Opus 4.6 with a script at `.claude/hooks/block-opus-46.ps1`. It parses stdin as JSON, then writes a reason to stderr and exits 2 for unreadable input or a matching `to_model`:

```powershell
$hookInput = $null
try { $hookInput = [Console]::In.ReadToEnd() | ConvertFrom-Json -ErrorAction Stop } catch {}
if ($null -eq $hookInput) {
  [Console]::Error.WriteLine("Blocked: can't read hook input")
  exit 2
}
if ($hookInput.to_model -match 'opus-4-6') {
  [Console]::Error.WriteLine('Opus 4.6 is retired for this project. Use a newer model.')
  exit 2
}
exit 0
```

Claude Code v2.1.251 or later runs it through this handler, registered under the PreModelSwitch event with the matcher `claude-opus-4-6`:

```json
{
  "type": "command",
  "command": "powershell.exe",
  "args": ["-NoProfile", "-ExecutionPolicy", "Bypass", "-File", "${CLAUDE_PROJECT_DIR}/.claude/hooks/block-opus-46.ps1"]
}
```